# Questions and Answers on the Standard Plugin Example

**What is the Standard Plugin Example?**
It is the file `examples/standard-plugin.md` in the plugin-structure skill, which belongs to the plugin-dev plugin in the GitHub repository anthropics/claude-plugins-official. The file describes `code-quality`, a sample Claude Code plugin, and introduces it as "A well-structured plugin with commands, agents, and skills."

**What does its manifest contain?**
The manifest, `plugin.json`, lists `name`, `version`, `description`, `author`, `homepage`, `repository`, `license` and `keywords`. In the sample, the name is `code-quality`, the version is `1.0.0` and the license is `MIT`.

**Are any of those fields more than a plain string?**
Two are. The `author` field is an object holding a `name` and an `email`, and `keywords` is an array of strings:

```json
"author": {
  "name": "Quality Team",
  "email": "quality@example.com"
},
"keywords": ["code-quality", "linting", "testing", "code-review", "automation"]
```

**How does a command reach a script bundled with the plugin?**
It uses `${CLAUDE_PLUGIN_ROOT}`, the variable that the plugin-structure skill presents for portable path references. The sample `lint` command, defined in `commands/lint.md`, executes the plugin's own linting script this way:

```bash
bash ${CLAUDE_PLUGIN_ROOT}/scripts/run-linter.sh
```

The path after the variable points to `run-linter.sh` in the `scripts/` directory at the plugin root.

**Which command and agent files does the sample include?**
Three command files (`lint.md`, `test.md`, `review.md`) are listed under `commands/`, and two agent files (`code-reviewer.md`, `test-generator.md`) are listed under `agents/`. Each is a single Markdown file.